Olumide calls Claude Code from a nightly script and wants each run lean, without the hooks, plugins and memory he uses interactively.

Claude Code 2.1.81 added the `--bare` flag for scripted `-p` calls:

```bash
claude --bare -p
```

In this mode Claude Code skips hooks, LSP (language server support), plugin sync and skill directory walks, and auto-memory is fully disabled.

Authentication is the catch. OAuth and keychain auth are disabled under `--bare`, so his usual login won't carry the script. He must provide `ANTHROPIC_API_KEY`, or an `apiKeyHelper` passed via `--settings`. Version 2.1.83 then made `--bare -p`, described as the SDK pattern, about 14% faster to the API request.